A solo in-house counsel at a retail chain plans to set up several legal plugins and does not want to describe her company in each one. The claude-for-legal plugins share a company profile at `~/.claude/plugins/config/claude-for-legal/company-profile.md`, and the `cold-start-interview` skill of the `employment-legal` plugin looks for it. If the file exists, Claude reads it and shows a one-line confirmation of her name, practice setting, company, industry and jurisdictions; she can say "update" to change it. Once she confirms, the company questions are skipped and the plugin-specific ones begin. If the file does not exist, Claude asks the company questions and writes the profile using `references/company-profile-template.md` in the plugin root. It then tells her: "I've saved your company profile — the other legal plugins will read it and skip these questions."